Asking HR software and IT service management systems questions in plain language, with no need to go through engineering teams, was a practice that operations staff at Bristol Myers Squibb had begun to adopt. Anthropic's case study "Speeding up new medicine discovery" presents it as the company's exploration reaching beyond the laboratory, and the tool behind those queries was Claude.